**Example `prompts/list` request (MCP 2026-07-28)**

The `prompts/list` request shown here asks a Model Context Protocol (MCP) server for its prompts and prompt templates. It uses the id `list-prompts-example`, and its `params` object contains only `_meta`. Inside `_meta`, the client declares protocol version `2026-07-28`, gives its name and version as `ExampleClient` and `1.0.0`, and sends an empty object for its capabilities.

```json
{
  "jsonrpc": "2.0",
  "id": "list-prompts-example",
  "method": "prompts/list",
  "params": {
    "_meta": {
      "io.modelcontextprotocol/protocolVersion": "2026-07-28",
      "io.modelcontextprotocol/clientInfo": {
        "name": "ExampleClient",
        "version": "1.0.0"
      },
      "io.modelcontextprotocol/clientCapabilities": {}
    }
  }
}
```